**Once my MCP client connects to an MCP server, what do they actually send each other? Do I make up my own message format?**

You don't invent one. After connecting, the client and server exchange specific message types that the Model Context Protocol (MCP) specification defines. Two request/result pairs are the main ones you'll work with:

- `ListToolsRequest` and `ListToolsResult`: the client asks which tools the server provides and gets back the list.
- `CallToolRequest` and `CallToolResult`: the client asks the server to run a particular tool with given arguments and receives the results.

For both pairs, the MCP client sends the request and the MCP server answers with the result.